**We collapse old turns into a short recap to control context size. What are my options on Claude Sonnet 5.6 so the prefix check passes?**

You have two. The problem arises when code trims, collapses, or summarizes older turns while keeping the latest turns unchanged. The thinking blocks in those kept turns reason about the original history, and that history is their prefix. Claude Sonnet 5.6 has preserved thinking, so the Claude API compares the prefix when the blocks come back, and a rewritten history fails the check.

The first option is to let the API write the summary. The second is to keep your own recap logic and remove the thinking from the turns you keep.